MCPB servers, which are local MCP servers packaged with their runtime, can serve UI resources exactly as remote MCP apps do, according to the build-mcpb skill in the mcp-server-dev plugin. The widget mechanism is transport-agnostic. Two examples are a local file picker that browses the actual disk and a dialog that controls a native app. Widget authoring is covered by the sibling build-mcp-app skill and works the same for MCPB; only the place where the server runs differs.